**So the per-domain reference files from data-context-extractor document keys and freshness too, not only columns?**

Yes. The example `references/orders.md` generated by `data-context-extractor`, from the `data` plugin in Anthropic's anthropics/knowledge-work-plugins repository, starts its table entry with location, description including grain (what one row represents), primary key, update frequency and partition column. For the fictional company ShopCo:

```markdown
### FCT_ORDERS
**Location**: `SHOPCO_DW.CORE.FCT_ORDERS`
**Description**: Fact table of all orders. One row per order.
**Primary Key**: `order_id`
**Update Frequency**: Hourly (15 min lag)
**Partitioned By**: `order_date`
```

A table with Column, Type, Description and Notes follows, noting for instance that `customer_id` is NULL for guest checkout. The file then lists relationships (it joins to `DIM_CUSTOMERS` on `customer_id` and is parent of `FCT_ORDER_ITEMS` via `order_id`) and sample queries.